**`list.append()` in Claude's web scraper review**

Python's `list.append()` adds an item to the end of a list. In the Claude Cookbook memory tool tutorial of May 22, 2025, Claude Sonnet 4.6 (`claude-sonnet-4-6`) reviews a multi-threaded scraper and blames this method for its missing results. The review says that `list.append()` is not atomic in all scenarios, meaning it does not always complete as one indivisible step. It goes on to say that simultaneous calls from several threads can interleave, so that one thread's append overwrites another's. The calls under review look like this:

```python
self.results.append(result)
```